**We allowlist executables for Claude's bash tool. Why would `ls; rm file.txt` still be a problem?**

*Our check looks at the first word of the command, and `ls` is approved.*

The semicolon lets a second program run after the approved one, and a first-word check never sees it. Commands from the Claude API bash tool are untrusted model output, so an allowlist of permitted executables is one of several controls to apply:

- Reject shell operators: `&&`, `|`, `;`, `` ` `` and `$()`.
- Run commands in an isolated environment: a container, a VM or a restricted user.
- Set timeouts and resource limits.
- Log every command.

Keep the allowlist rather than switching to a blocklist of forbidden commands, because a blocklist is not sufficient. Anthropic hosts no sandbox for this client-side tool, so the isolation is yours to provide.